Model inference and the app's configuration travel through the same destination when Claude Desktop is connected to Claude for Government. An IT administrator planning network rules for app traffic has to open that destination to Claude Desktop on all agency devices, with none left out. The destination in question is the Claude for Government host.